**First step for handing a CSV on disk to an agent**

Before a spreadsheet export on a developer's machine can be mounted in a Claude Managed Agents session, it is uploaded, and the session refers to it by the ID that comes back. In Go, open the file with `os.Open` and pass the opened handle along. The beta SDK method that accepts it is `client.Beta.Files.Upload`, and `file.ID` on the returned value is the identifier to keep.

```go
f, err := os.Open("orders.csv")
if err != nil {
    panic(err)
}
defer f.Close()

file, err := client.Beta.Files.Upload(ctx, anthropic.BetaFileUploadParams{File: f})
if err != nil {
    panic(err)
}
fileID := file.ID
```